A Zoom Meeting SDK for Web app that hangs, or whose interface appears in the wrong language, has initialized before its language finished loading. That is the diagnosis given under "Language Loading Timeout" in the Zoom plugin's troubleshooting guide, kept in the anthropics/knowledge-work-plugins repository. The remedy has two parts. The app first requests the language with `ZoomMtg.i18n.load('en-US')`. It then holds back `ZoomMtg.init({ ... })` and runs it only inside the callback given to `ZoomMtg.i18n.onLoad(() => { ... })`.